**Q: A colleague sent me a Safety Cases script that uses `ANTHROPIC_ADMIN_KEY` and `https://api.anthropic.com`. We're on a cloud platform, so can I run it unchanged?**

You'll need to adapt it. Samples for the beta Safety Cases API that send Claude API credentials to `https://api.anthropic.com` don't match Claude Platform on AWS or Claude Models on Google Cloud (Anthropic managed). In every request, swap in your platform's credentials and base URL. On AWS, that means AWS credentials and any region's base URL. On Google Cloud, it means Google Cloud credentials and the base URL without the workspace.

Then test by listing Safety Cases. A 200 response means that you can list them. An empty list with a 200 is still a pass.